**Our firm has Capital Group research connected. How does `/pre-meeting` use it?**

The `/pre-meeting` skill in Claude for Financial Advisors lists the research platform as source 9, with Capital Group as its example. A subagent named `research-read` does the reading, for up to three topics. Each dispatch to that subagent contains the topic alone, so no client data goes to the platform. The entries that come back are placed first in the prep document's Talking Points, as returned. If the meeting has no topic to research, or no research connector is in place, the document says nothing about the research platform. A research finding never fills in a missing client fact and never becomes a recommendation.